Blast Radius, the Claude Code mod that holds risky shell commands for a user's decision, previews two kinds of file deletion. When the command is `rm -r`, `rm -f` or `rm -rf`, its pane lists the files that would be deleted, along with their count and total size, and it expands globs and `~` to do so. When the command is `git clean`, the pane lists the untracked paths that would be removed, which the mod gets by running `git clean -n` with the same flags.